**WSL sessions on managed devices**

WSL sessions in Claude Code Desktop, which run a Code tab session inside a WSL 2 distribution on Windows, may be unavailable on devices that an organization manages. In that case, starting the session can fail with a message saying that the device is managed. The restriction behind that message is controlled by the organization's administrator.